1568 pixels on the long edge and 1.15 megapixels overall are the two ceilings a screenshot must stay under to avoid internal downscaling by the API. Breaking just one of them is enough to trigger the resize. Anthropic gave these numbers in "Best practices for computer and browser use with Claude" on May 13, 2026, and they belong to Opus 4.6, Sonnet 4.6 and Haiku 4.5, the models grouped there as the Claude 4.6 family.